Reading an organization role from the command line takes three shell variables: the organization UUID in `ORG_UUID`, a role ID such as `rbac_role_abc123` in `ROLE_ID`, and a compliance API key in `ANTHROPIC_COMPLIANCE_API_KEY`. With those set, this curl command sends the version header and the bearer token to the Claude API:

```bash
curl https://api.anthropic.com/v1/compliance/organizations/$ORG_UUID/roles/$ROLE_ID \
    -H 'anthropic-version: 2026-10-21' \
    -H "Authorization: Bearer $ANTHROPIC_COMPLIANCE_API_KEY"
```

The endpoint it reaches is called Get Compliance Role.